# Worked example: a self-hosting migration on Claude Models on Google Cloud (Anthropic managed)

A team uses Claude Managed Agents (beta) through Claude Models on Google Cloud (Anthropic managed), a platform where Anthropic operates the service. Their agent's bash commands must reach an internal build service that isn't publicly routable, so they plan to leave the cloud environment, where Anthropic runs the sandbox, for a self-hosted sandbox.

**What they keep.** The agent definition is unchanged. Their application continues with its Google Cloud credentials, and their skills and MCP servers come along.

**What they change.** They create a `self_hosted` environment and put its ID in new sessions and deployments.

**What they build.** A worker is the program that performs the agent's bash and file tool calls on the team's machines. This platform requires them to write it themselves instead of running a prebuilt one.

**What they skip.** On the Claude API, the switch adds three things: the environment, a worker, and an environment key generated in the Claude Console. The team needs only the first two, since their worker authenticates with the platform's credentials. Claude Platform on AWS works the same way.

**What they lose.** Memory stores normally survive a switch, but not here or on Claude Platform on AWS, where they work only in cloud environments.

One engineer suggests staying in the cloud environment and exposing the build service through an MCP tunnel, which connects Anthropic to a private MCP server. That route is closed: tunnels, in research preview, are offered only on the Claude API, regardless of environment type.